**Q: MCP tunnel Helm chart: where's it hosted, and how do I dump its defaults?**

The Anthropic Helm chart for MCP tunnels (research preview on Claude Platform) is referenced by the OCI address `oci://us-docker.pkg.dev/anthropic-public-registry/charts/mcp-tunnel`. Run `helm show values` against it and redirect the output to a file. For chart version 2.1.0:

```bash
helm show values \
  oci://us-docker.pkg.dev/anthropic-public-registry/charts/mcp-tunnel \
  --version 2.1.0 > values.yaml
```

The resulting `values.yaml` holds the chart's default settings and is the file you edit before installing. For a programmatic-access install, you fill in the `api.wif.*` keys with your federation rule ID and organization ID, and add a `gateway.config.routes` entry for every upstream MCP server that Claude should reach.